An operations lead switched her deployment agent to `auto` permission mode and saw that a few restarts went ahead without her approval function ever logging a request. The restart tool is marked `always_ask`, the TypeScript-only `permission_policy` value (Agent SDK v0.3.301 or later) that lets calls reach the `canUseTool` callback.

In the Claude Agent SDK, the auto mode classifier can approve some `always_ask` calls in `auto` or `plan` permission mode. To keep it from approving in place of her callback, she sets `destructiveHint: true` in the tool's annotations:

```typescript
tool(
  "restart_service",
  "Restart a running service",
  { service: z.string() },
  async (args) => ({ content: [{ type: "text", text: `...` }] }),
  { annotations: { destructiveHint: true } }
);
```

The hint has to be written out. `destructiveHint` normally defaults to `true`, but when it is unset it counts as `false` for `always_ask` calls, which left her tool open to the classifier's approval.